**Getting the links my tool returned into my own app**

*So my custom tool returns a few `resource_link` blocks and Claude uses them fine. But I'd also like my application code to grab those links and show them in our UI. Where do they turn up? We have one TypeScript service and one Python service on the Claude Agent SDK.*

Each language exposes them in a different place. In the TypeScript service, look at the user message: its `tool_use_result` field has a `resourceLinks` array, and you read the links from there.

In the Python service, when the tool is an `@tool` handler, you read the links from the text blocks of the tool result. Each link appears as a text block carrying its name, URI, and description.